Prefix matching in Claude API prompt caching works in one direction: a change invalidates what comes after it and nothing that comes before. A message added at turn 5 therefore invalidates nothing before turn 5, and the earlier turns remain cached. An edit to the system prompt sits ahead of the entire conversation history and forces all of it to be processed uncached. For this reason dynamic context belongs in `messages`, not in the top-level `system` text.